**What changes in old turns on a replay or fork**

A conversation resent by the SDK thread helper isn't identical to what you first wrote. In message threads, a beta feature of the Claude API, earlier turns go out again in cases such as a replay of the full conversation or the opening turn after copying the thread (`thread.fork()` in Python). The helper doesn't alter `system`, `tools` or the newest messages in those requests. What it drops from the older turns are their `cache_control` breakpoints. The `cache_control` set at the top level of the request is unaffected.